A score delta asks for trust, while actual output from a Claude-powered app can be inspected. To give reviewers something to inspect, a `/claude-api hillclimb` report picks two or three cases where the targeted behavior shows up. For each, it places the original version's transcript beside the winning version's transcript for the identical prompt. These comparisons are the before/after transcript pairs.